**`status` on `tool_result`: async calls and message placement**

`status` is an optional `tool_result` field in the Claude API, meant for slow custom tools. Using it, an application answers Claude's call before the tool has completed and supplies the real result in a later `tool_result` block. Placement rules still apply to the first answer: it must come in the message immediately following the assistant message with the `tool_use` block. Additional `tool_result` blocks for the same call are sent in later messages.